**The built-in tools of `agent_toolset_20260401`, grouped by purpose**

Claude Managed Agents bundles its prebuilt tools into a toolset whose type name is `agent_toolset_20260401`. The toolset holds eight tools. Two reach the web (`web_fetch` and `web_search`); the remaining six (`bash`, `read`, `write`, `edit`, `glob` and `grep`) work with a shell or with files, and they fall into four groups.

**Locating.** Two tools search, each with its own pattern language. `glob` performs fast file pattern matching with glob patterns, so it answers which files match a naming pattern. `grep` performs text search with regex patterns, so it answers where a piece of text occurs.

**Inspecting.** `read` loads a file from the local filesystem. Its reach goes past plain text: images, PDFs and Jupyter notebooks are readable too.

**Changing.** `write` and `edit` differ in granularity. `write` writes a file to the local filesystem, while `edit` carries out a string replacement within a file. Producing a new report suits the first, and correcting a single line in an existing file suits the second.

**Executing.** `bash` runs bash commands in a shell session.

The date-like ending of the type name explains why this list can be learned as a fixed one. The toolset is a versioned, static resource. When Anthropic's underlying tools change, a new toolset version is created, and `_20260401` labels this particular version. A developer who names `agent_toolset_20260401` in an agent's configuration therefore knows exactly what the agent is getting.